Developers of Model Context Protocol (MCP) clients and servers get half a month to report problems between the SDK betas and hard freeze, after which the specification changes only for critical fixes. The betas arrive 1.5 months ahead of the specification release, hard freeze comes at 1 month, and stable SDK versions are out before the specification itself. Experimental features and extensions fall outside these dates, which concern only what the tiering policy requires. The schedule is set for Tier 1 SDKs; other tiers are encouraged to match the beta timing.